**The MCP server dropdown in a new Managed Agents session**

The **MCP server** dropdown in the Claude Console is where Claude Managed Agents users pick an MCP tunnel (research preview), a connection to private Model Context Protocol servers. To reach it, create a session on the Sessions page (`platform.claude.com/sessions`) and select **Create new agent**, which makes the MCP server list editable. Under **MCP servers**, click **MCP server** and open the menu. Tunnels in the session's workspace with at least one active certificate appear at the top, above the public connector catalog.